A data operations lead at a utility knew that the old meter-reading loader sometimes accepted junk, such as letters in a number field. She asked whether verification would throw broken records at both versions.

In the Code Modernization plugin, `/code-modernization:modernize-verify` limits that. Malformed records break the input's own format: blanks or letters in a numeric field, a stray tab, a wrong length, a blank line. The command says they have no end, since every round can invent new ones and the old system tolerates each in its own odd way.

Claude reads `analysis/$system/INTENT.md` ("What must stay true") and tries malformed records only when it says behavior must match exactly, quirks included, or when there is no `INTENT.md`. Otherwise the fresh inputs stay valid, and Claude adds one line to `leftOut` saying malformed records were not tried and why, so a person sees where the check stops.